Prompt caching lowers the cost of knowledge graph extraction with Claude when the extraction schema and instructions stay fixed from one document to the next. Cache the system prompt and the schema, and only the document text is billed at full price. The Claude Cookbook knowledge graph guide extracts with `claude-haiku-5-5`, which it considers cheap enough for large corpora, and recommends caching as a further saving on top of that.